An analytics engineer at a bike-share operator is designing a warehouse table for the support agent's declined requests. The agent runs on Claude Managed Agents, and she would rather derive columns from the official definitions than guess from a few logged samples.

The Claude API reference has two schemas for this, both on `beta/sessions/events`:

- `beta_managed_agents_session_refusal`
- `beta_managed_agents_session_refusal_stop_details`

These cover refusals in Claude Managed Agents session events. A refusal ends the turn, and the `session.status_idle` event reports it. The similarly named `refusal_stop_details` on `messages` belongs to the Messages API and is a separate entry.

Two rules shape her table. The column for `stop_details` must allow `null`, which is its value on every turn that wasn't refused. Her "refused" flag should be true when `stop_reason.type` or `stop_details.type` is `refusal`, because either can be the only sign.